A month ago Kwame circulated a Claude conversation containing an early draft of his band's tour plan. The dates have since changed, and he wants people to stop opening the outdated version.

He shared it through a public link, the view-only snapshot available on Free, Pro, Max, and Ultra plans, and such a link can be turned off at any time. Kwame has two routes. He can open the chat's "Share" menu and set it to Private, or he can go to Settings > Privacy and find the chat under Shared chats. Either way, the link stops working immediately.

The switch has a limit. It disables the link on claude.ai only. If the drummer already took screenshots, or someone copied or archived the page, turning the link off can't remove those.